**Glossary: search terms for Claude Enterprise organizations that use CMEK**

**Customer-managed encryption key (CMEK).** A key that your organization provides to encrypt Claude Enterprise data such as chat content and attachments. Some data stays outside it.

**Takes effect.** The point from which your key applies, which comes up to a day after you add it. Plan for that delay. Content added on the day you add the key might be missing from search until it's next updated.

**Request URL.** The address that the web client or app requests. Some searches place the words you type into it, so those words might be recorded in logs outside your key. Two kinds of search are known examples: name-lookup boxes, and chat search in older mobile apps (Claude for iOS earlier than 1.260916, Claude for Android earlier than 1.261123). Treat the pair as examples, since other searches aren't ruled out.

**Name-lookup box.** A search box that finds items such as projects, artifacts, or members by name. Typing a colleague's name or a project title into one sends that text in the request URL. Switching between the browser and an app makes no difference, because the behavior applies on the web and in the apps. The search panel in the mobile apps' side menu belongs to this group.

**Title-only match.** The way search handles Cowork sessions in the cloud. Those sessions aren't indexed, so a phrase that appears inside one doesn't bring it up, while a phrase in its title can. Cloud runs of scheduled tasks count as such sessions.

**Next update.** The event that bounds most gaps described here. Content that might be missing from search because of when it was added is at risk of being missing until it's updated again.